**Q: Writing a key-fetching command for Claude Code's `apiKeyHelper` setting. What exactly does the output have to look like?**

There are three requirements:

- **Content:** stdout holds the key and nothing else, so no login banners or log lines.
- **Format:** the key is one token of printable ASCII, at most 16,384 characters long.
- **Exit status:** the command finishes with code 0.

Printing nothing, printing extra text, exiting with an error, or timing out leaves Claude Code without a key. The request then goes out with a placeholder credential, the API answers `401`, and you see "Your apiKeyHelper script is failing". Test by running the configured command directly in your shell and checking its output and exit code.